**Worked Example: Assessing a Résumé Screening Tool with aia-generation**

The aia-generation skill belongs to the ai-governance-legal plugin in Anthropic's claude-for-legal repository and drafts AI impact assessments. It can be invoked like this:

```
/ai-governance-legal:aia-generation "AI résumé screening for HR"
```

*Drafting the risks.* Suppose a first draft lists "Bias" as a risk. The skill counts that entry as too vague. Its own illustration of a better one reads: "Résumé scoring model trained on historical hires; if historical cohort was demographically homogeneous, underrepresented candidates may be systematically scored lower." That wording meets the standard shared with the PIA skill, under which risks are specific and tied to the design. The target for the whole table is 2-5 real risks, not 12 padded ones.

*Comparing with policy.* The use case is then cross-checked against the AI policy commitments in `~/.claude/plugins/config/claude-for-legal/ai-governance-legal/CLAUDE.md`. The result depends on what the company's policy says. If it prohibits AI use in this category, the instruction is to stop. If it requires human review and the tool has no human step, the design needs to change. A disclosure requirement with no mechanism built is also a mismatch, and a vendor missing from an approved vendor list means a procurement step is required. Each mismatch is flagged, and the policy or the design must change before deployment.

*Closing.* The output ends with a next-steps decision tree, per `## Outputs` in the plugin's CLAUDE.md. Claude adapts the five defaults (draft the X, escalate, get more facts, watch and wait, something else) to the résumé assessment, and the lawyer chooses among them.